**Home folders and SSH to Windows: two gaps in Claude Desktop's folder protection**

A home folder is an example of a folder that contains Claude Desktop's own data, and on such folders the app disregards an owner's instruction to block changes by Claude's file tools. A session that connects over SSH to a Windows machine isn't covered by that instruction either. Both exceptions belong to the "Read only" option for allowed workspace folders, found in Organization settings > Capabilities. That option is in beta on the Enterprise plan, is set by owners, and works with Claude Desktop 4.29.0 or later.